Edge case examples given to Claude can improve its performance in routing support tickets, according to the Claude documentation used in the Claude Cookbook guide "Retrieval augmented generation" (July 2, 2024). In the guide's recorded evaluation, an answer generated by Claude 3 Haiku broke the edge cases into four types: implicit requests, emotional prioritization, intent vs. routing, and issue prioritization. The Claude 3.5 Sonnet judge marked that answer correct, noting that the breakdown added detail without contradicting the reference.